Priya leads a platform team at a logistics company whose developers run Claude Code through Amazon Bedrock. A colleague told her about a guided setup that teaches auto mode about a project's environment, and she wants to know whether it is available on her team's cloud provider.

It is. Anthropic's Claude changelog announced that Claude Code's `/auto-mode-setup` command became supported in sessions on Amazon Bedrock, Google Cloud, and Microsoft Foundry. Bedrock is on that list, so her developers can run it in their sessions, as can teams on Google Cloud or Microsoft Foundry.

A developer enters the command in a session:

```
/auto-mode-setup
```

It reads the project and the developer's recent sessions in it, then drafts the `autoMode.environment` entries, which tell auto mode's classifier which repos, buckets, and domains the developer trusts.